A physiotherapist is rebuilding her clinic's booking page, and every draft she gets looks like a hundred other sites. She wants help deciding how it should look, not only help writing code.

The frontend-design skill addresses this. It lives at `plugins/frontend-design/skills/frontend-design/SKILL.md` in the GitHub repository anthropics/claude-plugins-official. Its description reads: "Guidance for distinctive, intentional visual design when building new UI or reshaping an existing one. Helps with aesthetic direction, typography, and making choices that don't read as templated defaults."

Her project is the second case in that description, reshaping an interface that already exists, and a brand-new page would be covered too. The Frontend Design plugin's README says Claude uses the skill automatically for frontend work, so her request can be as plain as the README's example: "Design a settings panel with dark mode".